`review_date` is the end date of an attestation in Security posture, the claude.ai page that compares an organization's Claude settings with recommended security controls. An attestation is a person's recorded statement of how the organization stands on a control. When `review_date` arrives, the attestation stops being in effect. It can also end in two other ways. Someone can clear or change it. On an automatic or information-only control, a change in the current value ends it, and for an accepted risk on some automatic controls, a passing check ends it too.